A tax-preparation helper routes hard questions to Claude Fable 5.2 and hands the conversation to Claude Fable 5.1 for follow-ups. No request fails, yet the first reply after each handoff is slower and pricier than the developer expected.

Claude Fable 5.1 can't read thinking blocks from Claude Fable 5.2. When a router switch, a client-side retry, or a classifier refusal fallback moves a conversation from Claude Fable 5.2 to another model, Claude Fable 5.1 included, the API drops whichever blocks the new model can't read. The request succeeds, and the dropped input tokens aren't billed. The receiving model then works without that reasoning, which can raise cost and latency on the first turn after the switch.

The reverse handoff behaves differently: Claude Fable 5.2 reads Claude Fable 5.1's blocks, so a move from `claude-fable-5-1` to `claude-fable-5-2` keeps the earlier reasoning.